Sometimes a Java application has to hand one particular Claude API key to its client instead of letting credentials resolve from the environment. The Anthropic Java SDK covers that narrow case through the client builder: start with `AnthropicOkHttpClient.builder()`, finish with `.build()`, and supply the key between them with `.apiKey(...)`. Reserve the pattern for that need alone.

```java
AnthropicClient client = AnthropicOkHttpClient.builder()
    .apiKey("your-api-key")
    .build();
```